**Was Pensive's choice of Claude purely about accuracy scores?**

No. Beyond performance metrics, instruction following mattered, meaning how reliably a model sticks to the rules it is given. Anthropic's case study on Pensive, which builds AI teaching assistants for universities, calls Claude's instruction-following capabilities essential for maintaining academic integrity. Co-founder Yoonseok Yang made the comparison himself: "Claude models follow instructions better than other models." His remark covers Claude models generally, while the versions named in the Pensive case study are Claude 3.5 Sonnet and Claude 3.7 Sonnet. The practical reason is policy enforcement. Pensive needs the model to uphold educational rules such as requiring students to show their work before they receive help.